An IT consultant supports two factories, and at each one the connection to the business system shows up under a different server name. She needs a dependable way to tell whether the link is really working. The Claude for Manufacturing plugin treats an ERP connector as live only when its tools exist in the current session and return. For Infor M3, the server's own name differs per company, but the tool names do not. They follow this pattern:

```
M3_<program>_<transaction>
M3_MNS150MI_GetUserData_CurrentUser
```

The second line is an example tool name. At both factories she looks for tools beginning with `M3_` and checks that they answer. For Oracle NetSuite, the other ERP the plugin supports, the same rule applies to the NetSuite connector's tools.